Two neighboring Claude API configurations, such as the same model at adjacent effort levels, can swap rank between runs simply because agent loops are nondeterministic. A comparison is not settled while that keeps happening. For production workloads, the Claude Cookbook's "Cost Optimization on the Claude API" (August 9, 2026) sets the stopping point at the moment the error bars are narrow enough that the ordering of adjacent configurations holds steady from run to run. The way to reach it is to run more eval trials per configuration.